**Before Scale and at Scale: A Comparison**

Anthropic's "The Founder's Playbook: Building an AI-Native Startup" describes four startup stages (Idea, MVP, Launch and Scale) and often explains the last by contrast with the first three.

| Area | Earlier stages | Scale stage |
|---|---|---|
| Steering growth | Closeness to users, tight feedback loops and founder instinct | Systematic growth sustained by mature organizational operations |
| Operational systems | Launch work was creating them | Maturing them until fully trustworthy, then actually trusting them |
| Technical focus | The codebase: the right solution without technical debt, then hardened security and compliance | Everything around the codebase: support infrastructure, documentation, reliability guarantees |
| Organizational functions | At Launch, automating workflows that consumed founder attention | A broader set, including financial reporting, compliance monitoring, contract management and customer support |
| Source of customers | Often founder-led selling, from a well-timed Product Hunt post to personal relationships with early customers | A dedicated growth engine for new and broader audiences |

The scale of the shift, in the guide's terms, is from thousands of users to millions and from one market to many.

Several rows carry conditions. Trusting operational systems can go wrong in two directions: a handoff that is too large and too fast, especially to AI-automated systems, lets critical decisions happen without context only the founder has, and a handoff delayed too long can turn the founder into a bottleneck. Larger-scale customers and institutional buyers on multi-year contracts want the support, documentation and reliability pieces before signing and enforce them afterward. Hiring, payroll, accounting and legal operations are generally needed however many people run the company. Organic growth, the guide says, has a ceiling that most startups reach during Scale, visible in flattening user curves, rising customer acquisition costs and a pipeline that moves only when the founder is personally involved.